**Fastest route to an enforced Claude Code policy**

Suppose you have a list of Claude Code controls to enforce and want them on developers' machines with the least setup. Put the matching keys in JSON laid out exactly as they would be in `settings.json`, and name the file `managed-settings.json`. No new format has to be learned, since the structure is shared. Whether a given key is settable from a managed source (a policy that the organization delivers) is noted key by key in the settings reference.